To catch problems in existing work before adding to it, a builder can ask Claude to look for anything wrong with what is already built and only then start on the next thing. Idriss Benguezzou recommended this loop after the Built with Opus 4.7 hackathon and called it "underrated." Benguezzou co-built the factory-maintenance project ARIA (Adaptive Runtime Intelligence), whose advice to other builders was summed up as "Let Claude audit."